A farm-equipment dealer's parts-lookup agent was midway through a sandbox migration when its Google Kubernetes Engine (GKE) cluster reached 1.37.2-gke.1325000. The agent runs on self-hosted Claude Managed Agents, whose sandboxes were moving from Agent Sandbox API `v1alpha1` to `v1beta1`. The maintainer needs to pick a repair, and one command decides which:

```bash
kubectl api-versions | grep agents.x-k8s.io
```

If both versions appear, fix the stored versions by recording `v1beta1` as the only one. That fix could make every object of a type unreadable, so ask Google Cloud support first, unless every object was already patched to `v1beta1` on 1.36.3-gke.1767000 or a later 1.36 version.

If only `v1beta1` appears, go through the environments one at a time. Reinstall the sandbox chart wherever the install still uses `v1alpha1`. In the others, update the owner references (step 6 of the move):

```bash
for object in $(kubectl -n cma get pvc,secrets,pods,services -o jsonpath='{range .items[?(@.metadata.ownerReferences[0].apiVersion=="agents.x-k8s.io/v1alpha1")]}{.kind}/{.metadata.name} {end}'); do
  kubectl -n cma patch "$object" --type=json -p '[{"op":"replace","path":"/metadata/ownerReferences/0/apiVersion","value":"agents.x-k8s.io/v1beta1"}]'
done
```

Afterward, check the migration.